# Reply to a teammate: what self-hosting would change for our build agent

Hi Tomás,

You asked whether our Claude Managed Agents build agent can compile and test on our own machines, next to the build cache. It can. We would give it an environment with `config.type: "self_hosted"` in place of `config.type: "cloud"`, the type in which Anthropic operates the container. Bash commands, file operations and code would then execute inside a container of ours, and the sandbox's filesystem contents and outgoing network traffic would remain in our environment.

Your diagram draws the entire agent inside our rack, which overstates the move. Tool execution is the only piece that relocates. The agent loop keeps running on Anthropic's orchestration layer, and the model cannot act on a test failure it has not seen, so each tool's input and output crosses Anthropic's control plane. When the agent prints a log file, that printed text is a tool output and travels accordingly.

Please add two more arrows. The agent's skills are stored by Anthropic, and so are the contents of any memory store we attach. Both get copied into our sandbox for the session, and the memory arrow points both ways because changes sync back.

One box also has to leave our rack altogether: `web_search` and `web_fetch`. Anthropic's servers execute those two tools for cloud and self-hosted environments alike. If the build agent has no use for the web, we can turn them off in the agent toolset. If it needs a few reference sites, the toolset lets us restrict them with `allowed_domains` or `blocked_domains`.

Send me the revised diagram when it is ready.

Ines